To avoid running Zoom Virtual Agent code before the SDK is ready, a developer should hold off registering any logic until the `zoomCampaignSdk:ready` event, and should favor `waitForReady()` wherever that function is available. This advice comes from "Common Drift and Breaks", the Virtual Agent troubleshooting guide in the Zoom plugin for Claude. The problem it addresses shows up as an undefined `window.zoomCampaignSdk`, which the guide labels "SDK Not Ready".